`label_id` is the GUID of a Microsoft Purview sensitivity label, and every entry in the Compliance API's `purview_sensitivity_labels.labels` array has it. The other fields of an entry, such as `entra_tenant_id`, `set_at`, and `has_protection`, can be `null` or absent. Anthropic reads the values from the uploaded file, and anyone who can edit that file can change or remove them before upload. These labels are in beta for Claude Enterprise organizations.